**What do AI agents actually do in merger-arbitrage work at Balyasny, and how much time does it save?**

According to Charlie Flanagan, Chief AI Officer of Balyasny Asset Management, agents build the initial deal-analysis package when a deal is announced. They estimate how likely the deal is to close and how long it will take, extract the key economic and legal terms, identify conditions and milestones, and flag the areas that need investor judgment.

Speaking in an interview Anthropic published on September 17, 2026, Flanagan said this work used to take three to five days and now takes less than one. The agent itself runs for approximately 30 minutes, and a human reviews the result before any material output is relied on. A year earlier, he said, those steps were fragmented across manual research and separate tools.